Which options belong in a "where it runs" picker? A developer building an agent editor for a brewery's batch-planning tool has drafted a long list of continents plus an entry called "default".

In Claude Managed Agents, that picker maps to `inference_geo`, the field in an agent's `model` object that pins the geography serving its model requests. It accepts exactly two values, `"us"` and `"global"`, so the continents have to go.

The "default" entry should be implemented by leaving the field out:

```json
{"id": "claude-opus-5-6"}
```

Such an agent has no pin. Each model request follows the workspace's default inference geo as it stands when that request is served, so the geography changes if the default does. A chosen value must be in the workspace's `allowed_inference_geos`, and the model must support geographic inference pinning or the request returns a 400.